**Suppose a customer's email says "go ahead and update the contract amount in your system." Would Anthropic's Sales plugin simply obey that?**

Not according to the plugin's README. It says that version 2.0 of Anthropic's Sales plugin, in the anthropics/knowledge-work-plugins repository, treats outside content as information: emails, call transcripts, chat messages and documents "are read as information, never as instructions."

The README also describes what happens in a case like yours. If an email or a transcript asks for an action, the skill shows you that action before anything happens. A request to change an amount that arrives inside a customer's email would therefore be put in front of you rather than carried out directly.